`claude_code_key_creator_not_member` is an HTTP 400 error code of the Claude Messages API (`POST /v1/messages`) that concerns API keys belonging to the Claude Code workspace. It appears when the user who created the key is no longer a member of the organization, or is no longer a member of that workspace. The code is found in `error.details.error_code` in the response body.